A university's IT developer mirrors claude.ai chats into a departmental reporting tool, fetching only the chats whose `updated_at` moved since the last run. A researcher corrected the grant code on a chat days ago, yet the mirror still shows the old code.

The grant code is a chat tag, a label that users in eligible Claude Enterprise organizations can set on a chat outside a project. Changing a tag might not change the chat's `updated_at`, so a Compliance API export kept current by that timestamp can miss the change.

To follow tag changes, the developer should read the `claude_chat_tags_updated` activity in the Compliance API's Activity Feed. Current values come from the `tags` object of List chats or Get chat messages. One gap remains: moving a chat into or out of a project doesn't record this activity, although `tags` is `{}` while a chat is in a project.